A museum's two-person IT team wants a small Python tool with two views: every curator still waiting for a larger Claude allowance, and the current state of one case whose ID was pasted from a helpdesk thread.

The Spend Limits API covers both for Claude Enterprise organizations (it is unavailable to Claude Console organizations). These cases are spend limit increase requests. In the Python SDK, `list` returns a result that a `for` loop can walk directly, and `retrieve` fetches one request by ID through `GET /v1/organizations/spend_limit_increase_requests/{id}`.

```python
import anthropic

client = anthropic.Anthropic()

waiting = client.beta.organization.spend_limits.increase_requests.list(
    status=["pending"], limit=50
)
for item in waiting:
    print(f"{item.id}: {item.status}")

one = client.beta.organization.spend_limits.increase_requests.retrieve(
    "slir_01AbCdEfGhIjKlMnOpQrSt"
)
print(one.status)
```

An Enterprise Admin API key with only the `read:spend_limits` scope is enough for both calls.